Marta is writing a typed client library in her spare time and needs to define the structure that represents a service account's removal from a workspace. In the Claude API, that structure is the `ServiceAccountRemoveResponse` object, and it has three fields:

```
type: "service_account_workspace_member_deleted"
service_account_id: string
workspace_id: string
```

The `type` field holds the value `"service_account_workspace_member_deleted"`, which is also its default, so Marta can model it as a fixed literal. The other two fields, `service_account_id` and `workspace_id`, are both strings. They hold the IDs named in the delete request, which goes to the Delete Service Account Workspace Member endpoint at `DELETE /v1/organizations/workspaces/{workspace_id}/service_accounts/{service_account_id}`.